A farm-advisory company wants a harvest-week runbook for lifting the spending ceiling on crop-report jobs. Its on-call staff work variously in Python, TypeScript, Ruby, C# and a terminal, and each needs the exact thing to type.

In Claude Managed Agents (beta), a session created with a budget loses its cap when an update sends an explicit null for `budget`:

| Tool | Form |
| --- | --- |
| Python | `budget=None` |
| TypeScript | `budget: null` |
| Ruby | `budget: nil` |
| C# | `Budget = null` |
| CLI | `--budget null` |

Work that paused at the cap resumes automatically. The runbook should carry a warning that removal is one-way: a non-null `budget` is accepted only on a session that currently has one. If a ceiling should remain after harvest week, staff should raise `max_list_cost` (in cents, so "500" is $5) instead.